**Short sessions that fit in the context window**

An agent on the Claude API whose sessions end well before the context window fills already has room for its full history. Summarizing that history would discard detail without solving any problem. For this workload the feature to leave out is compaction, the primitive that distills a context window into a summary so long conversations can continue. Its loss of specifics is a cost worth paying only when the extra headroom is needed. Confirm on your own agent that sessions really do stay well under the limit.